# Case notes: three customers, one set of approved criteria

The platform in these notes serves Claude to its own end customers on Claude Platform, and Anthropic has approved its eligibility criteria for Enterprise Frontier Safeguards (EFS) in writing. Those criteria were therefore the first test for each customer below, and every file records the criteria, the date and the result.

**Customer A: passed, with a direct agreement.** Both conditions for skipping Anthropic's eligibility list held, so the platform marked A as eligible. Anthropic takes that mark in place of verifying A itself. No EFS verification link was created or sent. While the user profile was being marked, the Claude Console showed a link to the Verification Portal (https://portal.anthropic.com), and the operator left it alone because a marked customer's onboarding doesn't need it.

**Customer B: passed, with no direct agreement.** A passing result is half of the requirement. Marking without the list also depends on a direct agreement between the customer and the platform, so that route was closed for B.

**Customer C: failed.** The failed result was recorded, and the platform went on to check Anthropic's eligibility list, which is the next step for any customer who misses the written criteria. C turned out not to be eligible and became a "customer without EFS". That term covers a customer who isn't eligible, and also one who gets neither EFS nor zero data retention (ZDR) from the platform. C had no user profile yet, so the platform created one and left it unmarked. C's requests carry that profile's ID and go through the workspace without EFS. Had C already been on EFS, the separate procedure for moving a customer's traffic off EFS would have applied.